The Migma email marketing plugin for Claude includes tools for domains and for webhooks. Four of the listed tools concern domains and DNS: `migma_check_domain_availability`, `migma_buy_domain`, `migma_create_managed_domain` and `migma_add_dns_record`. Two concern webhooks: `migma_create_webhook` and `migma_delete_webhook`. All six appear in the tool list on Migma's Claude marketplace page.